Before a release, a QA lead sees the list of open security findings shrink and wants to separate real repairs from items that were waved away. The Compliance API feed distinguishes them for Claude Code Security:

```
GET /v1/compliance/activities?activity_types[]=claude_code_security_vulnerability_updated
```

A `claude_code_security_vulnerability_updated` activity records that a vulnerability finding was dismissed, restored, marked fixed, or reopened. Its `action` is `"dismissed"`, `"fixed"`, `"restored"`, `"unfixed"` or `"unspecified"`, and each entry includes `scan_id` and `actor`.

For dismissed items he reads `dismissal_reason`, an optional string or null that holds the categorized dismissal reason. It is set only when the finding was dismissed, so entries with `"fixed"`, `"restored"` or `"unfixed"` won't have one. Findings that were permanently deleted are recorded under another type, `claude_code_security_vulnerability_deleted`, which he needs to request as well to account for every removal.